To keep a hiking companion focused on the trail section of a parks site, its developer copies one entry, `example.com/trails`, into the filters for both searching and page reading. The two tools won't interpret it alike.

On the Claude API, web search supports subpaths in domain filter entries and matches anything after the path, so `example.com/trails` matches `example.com/trails/ridge-loop`. Web fetch compares the domain only, and an entry that includes a path never matches a web fetch URL. Each tool needs its own list:

```json
[
  {
    "type": "web_search_20250305",
    "name": "web_search",
    "allowed_domains": ["example.com/trails"]
  },
  {
    "type": "web_fetch_20250910",
    "name": "web_fetch",
    "allowed_domains": ["example.com"]
  }
]
```

Search stays within the trail pages. Fetch is allowed across the whole `example.com` domain, since its filter can't be narrowed to a path.